**The `autoMode` block in Claude Code settings**

The `autoMode` block configures the classifier that checks actions in Claude Code's auto mode. It must live in `~/.claude/settings.json`, because the classifier ignores `autoMode` in project settings. Every list you set should contain `"$defaults"`; without it, your entries can replace that list's built-in rules instead of being added to them.

```json
{
  "autoMode": {
    "environment": [
      "$defaults",
      "Source control: github.com/example-org and every repo under it",
      "Trusted internal domains: *.internal.example.com"
    ],
    "allow": [
      "$defaults",
      "Deploying to the staging namespace is fine, it's isolated from production and resets nightly"
    ]
  }
}
```